Moving into a Cowork cloud sandbox, where Claude runs code, used to be the event after which a chat counted as a session, including on days following the move. That was the old rule of the Claude Enterprise Analytics API. Anthropic's Nov 20, 2026 change started a gradual replacement with a rule tied to each UTC day on which Claude successfully runs a Bash command or creates or edits a file in the chat.